Salesforce in Claude is a plugin for Claude, built with Salesforce, that Anthropic announced as available in beta on September 15, 2026. The announcement was an entry in the Claude changelog titled "Salesforce in Claude is now available in beta," tagged with the feature Plugins and the department Sales. The plugin gives a seller access to accounts, opportunities, and pipeline from Salesforce while working in Claude.